If one agent must use `status: "running"` tool results on any platform that offers them, from the Claude API to Amazon Bedrock to Microsoft Foundry (hosted on Azure), its model has to be on each platform's list. That narrows the choice to six: Claude Haiku 5.5, Claude Sonnet 5 or 5.5, and Claude Opus 4.8, 5 or 5.5. On Amazon Bedrock (bedrock-runtime), calls must go through InvokeModel rather than Converse, and AWS GovCloud is excluded. This is the common set for async tools on the Messages API.